Two files in one long prompt are clearer when each file's text and metadata are labeled. The layout below does this for current Claude models (Claude 4.6 and later, plus Claude Haiku 4.5), with the instruction written last, outside the markup.

```xml
<documents>
  <document index="1">
    <source>annual_report_2023.pdf</source>
    <document_content>
      {{ANNUAL_REPORT}}
    </document_content>
  </document>
  <document index="2">
    <source>competitor_analysis_q2.xlsx</source>
    <document_content>
      {{COMPETITOR_ANALYSIS}}
    </document_content>
  </document>
</documents>

Analyze the annual report and competitor analysis. Identify strategic advantages and recommend Q3 focus areas.
```

Every file gets a `<document>` tag, which contains `<source>`, any other metadata subtags, and `<document_content>`.